# Migration guide: replacing your own summarizer with Claude API compaction (Python)

Suppose your app condenses old messages itself and resends the latest turn with its thinking. On a model with preserved thinking, such as Claude Fable 5.1, that thinking fails the prefix check, the comparison of a returned thinking block with the conversation that produced it. Your summary displaced the messages the thinking followed. An API-written summary is accepted by the check, so on-demand compaction (beta) is the route that can keep the thinking valid.

Assume `history` holds two user/assistant turns, and `SYSTEM` and `THINKING` are the values used for both.

**Step 1: ask for the summary.** Pass only the messages to be summarized.

```python
MODEL = "claude-fable-5-1"
BETAS = ["compact-2026-09-04", "thinking-binding-controls-2026-08-01"]

summary = client.beta.messages.create(
    model=MODEL,
    max_tokens=16000,
    system=SYSTEM,
    betas=BETAS,
    thinking=THINKING,
    messages=history[:2],
    compaction={"type": "summarize"},
)
if summary.stop_reason != "compaction":
    raise SystemExit(f"No summary: {summary.stop_reason}")
```

The slice covers the oldest turn alone. Any `stop_reason` besides `"compaction"` signals that there is no summary to use. The second beta header is needed when `THINKING` sets `prefix_mismatch_behavior`.

**Step 2: rebuild the history.** The compaction block leads as an assistant message, the kept turn follows unchanged, and a fresh `user` message ends the list.

```python
history = [
    {"role": "assistant", "content": summary.content},
    *history[2:],
    {"role": "user", "content": "Which day should the release go out?"},
]
```

Summarized messages are not sent again, and `system` and `tools` remain as they were.

**If you'd rather keep your summarizer.** Send a single user message containing only your summary and the next instruction, with no earlier turns. That request carries no old thinking blocks, and the thinking produced from then on is valid.